The brand designer at a travel company needs to see which ads are attached to each of the company's Realize campaigns, so he can tell whether an old image is still in use. In the Realize Plugin, available from the Claude plugin marketplace, this job belongs to the `campaigns` component. It lists and inspects Realize campaigns along with their creatives/items. There is one condition: it is meant to be used after an `account_id` is resolved. That identifier comes from the plugin's `accounts` component, which discovers Realize accounts and captures the `account_id` that every other Realize MCP tool requires. So the account is found first, and `campaigns` then shows the campaigns and the items in them. Changing an item is handled by a different component, `manage-campaigns`.